**Q: I'm fairly new to handing designs to developers. How does Anthropic's design-handoff skill break down what a handoff should contain? I seem to remember five categories.**

Five is right. The `design-handoff` skill in the design plugin of Anthropic's anthropics/knowledge-work-plugins repository sorts the contents of a developer handoff into these areas:

1. Visual specifications, such as measurements and design token references.
2. Interaction specifications, such as hover states and gestures.
3. Content specifications, such as character limits and truncation.
4. Edge cases, such as missing data or slow connections.
5. Accessibility, such as focus order and ARIA labels.

The skill lists them under the heading "What to Include", each with its own short checklist.